**Our onboarding team wants to see who joined our Claude Enterprise organization lately. Do I have to pull everyone and sort by date myself?**

No sorting is needed. In the Claude Admin API, `GET /v1/organizations/users` returns your Claude Enterprise organization's members with the most recently added first, so the newest people are already at the top. The request requires the `read:members` scope on your Enterprise Admin API key. Each member object includes an `added_at` timestamp if you want a cutoff date.

With the Python SDK and your Admin API key in `ANTHROPIC_API_KEY`:

```python
import anthropic

client = anthropic.Anthropic()

users = client.organization.users.list(limit=20)

for user in users:
    print(f"{user.id}: {user.email} ({user.role})")
```

While you iterate, the SDK fetches further pages, so `limit` sets the page size rather than the total.